# Agent Identity: Why Claude Tag Gives Claude Its Own Accounts

Claude Tag is what Anthropic calls a "multiplayer" AI experience: Claude sits in a shared channel alongside many people at once and draws on tools and context that belong to the workspace. Its access model is called agent identity. Under it, Claude has accounts of its own for those tools, set up by an admin and tied to the workspace, and it does not use any one individual's accounts. Permissions move from per-user to per-channel.

A personal assistant works differently. One person connects platforms such as Google Drive, GitHub or a calendar, and the model acts with that person's permissions. Anthropic gives two reasons why this "act as the user" approach breaks down for Claude Tag.

The first is increasing agent autonomy. Anthropic's post on agent identity stated that the length of a task an AI agent can reliably complete on its own had been doubling roughly every four months. Agents now schedule their own tasks for later and respond to events long after the person who asked has logged off.

The second is multiplayer teams. In a channel where three engineers and a PM are debugging together, several people are steering, and no single person's permissions would be the right choice all of the time.

Claude therefore acts as itself in a channel where Claude Tag is active. It has an account in each system it touches: it posts in Slack as the Claude app, opens pull requests as the Claude GitHub App, and queries the data warehouse under a service account provisioned by an admin. Since no personal user credentials are in play, Anthropic says, a shared channel can never become a side door into someone's private documents.